A game studio's tools programmer, Mei, believes she enabled scripted, multi-call runs in Claude Code last week. Today Claude still asks for one Bash or Edit call at a time, and the session shows no notice explaining why.

She is after Code Mode, an experimental feature that is off by default and lets Claude write JavaScript to make several tool calls in one step. When no line about Code Mode appears at all, the version comes first:

```bash
claude --version
```

Code Mode requires Claude Code v2.1.323 or later, so anything older needs an update. Next, Mei checks that `CLAUDE_CODE_EXPERIMENTAL_CODE_MODE` is `1` in her shell or in her user settings. She also removes any `0` value for that variable from the shell, from her user settings, and from any file she passes with `--settings`.